`CLAUDE_CODE_ENABLE_CFC` decides whether a Claude Code CLI session starts with Chrome integration: `1` starts it on, `0` starts it off. The variable overrides the `claudeInChromeDefaultEnabled` setting, while the `--chrome` and `--no-chrome` flags override the variable and the setting alike. Claude Code ignores a value of `1` placed in project or local settings.

```bash
export CLAUDE_CODE_ENABLE_CFC=1
claude
```